Shortly before a customer demo, a support engineer finds that the company's Electron desktop app no longer gets into its embedded Zoom meeting. He has little time and wants a short checklist instead of a full API reference.

The `zoom-meeting-sdk-electron` skill in the partner-built Zoom plugin, in Anthropic's knowledge-work-plugins repository, comes with one. Its `RUNBOOK.md`, listed under Operations, is a 5-minute preflight and debugging checklist, which fits the time he has.

If the checklist doesn't settle the matter, the skill has three troubleshooting documents for the Zoom Meeting SDK on Electron:

- `troubleshooting/common-issues.md` covers common issues.
- `troubleshooting/version-drift.md` covers version drift.
- `troubleshooting/deprecated-and-contradictions.md` covers deprecated features and contradictions.

Because the runbook is a preflight list as well as a debugging one, he can also run through it ahead of the next demo.